Months of manual effort, or professional fees too high to afford: those were the alternatives Anthropic's case study describes for analyzing historical Bell Systems documents and preparing the permit applications needed to remove Lake Tahoe's lead cables. Working with Claude, a small community group assembled its research foundation in a matter of weeks. The group was the Tahoe Lead Removal Project.